"Your Claude account is connected, but it doesn't have access in this organization yet" is the reply Claude Tag gives in a Slack DM when the sender lacks a qualifying seat. Qualifying means a seat that includes Claude Code or, on the Enterprise plan, Cowork access on a **Standard** seat or a usage-based **Chat** seat. An admin assigns one on the **Members** page at `claude.ai/admin-settings/members`. The user then mentions Claude in the same DM thread, and a normal reply confirms that the fix worked.